Comparing Claude Mythos 5.2, Mythos 5.1 and Mythos 5 on the same desktop task requires a platform that lists all three for the computer use tool (screenshot, mouse and keyboard control). Four platforms do, and they share one list of non-beta models on the Messages API. It also holds Claude Fable 5.2, 5.1 and 5, Claude Opus 5.6, 5.5, 5 and 4.8, Claude Sonnet 5.6, 5.5 and 5, and Claude Haiku 5.5. No platform lists more. The four are the Claude API, Microsoft Foundry (hosted on Anthropic), and Google Cloud in its Anthropic managed and Google managed forms.